"Template chrome" is the frontend-design skill's term, in anthropics/claude-plugins-official, for details of AI-generated design that appear whatever the subject. The skill lists six: a tracked-out ALL-CAPS eyebrow label above every heading; meta strings joined with middle dots ('A · B · C'); labels built as 'WORD — fragment' with a spaced em dash; tinted near-black (#0B0B0B, #111) standing in for black; a monospace face for small data labels; and a '→' appended to link and button text.